`external_key_id` carries a company's customer-managed key in the Admin API request that creates its Enterprise Frontier Safeguards (EFS) workspace on Claude Platform. Keys are optional, so only companies that use one set it. The name differs by language:

| Language | Name |
| --- | --- |
| Java | `externalKeyId` |
| PHP | `externalKeyID` |
| C#, Go | `ExternalKeyID` |

Check the value before sending the request, since the key can't be detached once it's attached.